Some bottles in a wine-cellar app have no vintage, so its Java developer tries to let Claude leave that value out by writing `@JsonProperty(required = false)` on the field. The derived schema still demands it.

That is how structured outputs work in the Claude Java SDK: a JSON schema derived from a class always marks all properties as required, and the SDK ignores the `false` value in `@JsonProperty(required = false)`. Plan for the property to be present every time. A description, added with Jackson's `@JsonPropertyDescription`, can name the value that stands for "nothing here":

```java
static class Bottle {
    public String producer;

    @JsonPropertyDescription("The vintage year, or 'none' if the wine is non-vintage.")
    public String vintage;
}
```

The app then treats `none` as an empty vintage after parsing.